**Shipping a second plugin to the same team**

Ines leads a mobile team. Her colleagues already install her greeting plugin from a shared catalog, and she has now built a release-notes plugin that she wants to hand out the same way.

Her catalog is a Claude Code plugin marketplace: a directory or repository with a `.claude-plugin/marketplace.json` file that lists plugins and where to fetch each one. A marketplace can list as many plugins as she likes. Every distributed plugin is one object in the `plugins` array, so a second plugin means a second object:

```json
{
  "name": "my-marketplace",
  "owner": { "name": "Ines" },
  "plugins": [
    { "name": "my-first-plugin", "source": "./plugins/my-first-plugin" },
    { "name": "release-notes", "source": "./plugins/release-notes" }
  ]
}
```

After the edit she runs `claude plugin validate ./my-marketplace` in her shell and installs the new plugin on her own machine before sharing it.